**Glossary: six terms for scheduled work in self-hosted Claude Managed Agents**

Access to self-hosted Claude Managed Agents is by request through your Anthropic account team.

**Scheduled deployment.** A saved arrangement that runs an agent at set times. It suits repeating work, such as a nightly report, when you don't want to maintain a scheduler. The feature isn't available if your own authorization service replaces the built-in roles. Deployments that already exist then stop running with no alert, and a scheduler such as cron has to start each session.

**Run.** One execution of the schedule. Your server starts a new session for every run.

**Initial events.** The events a run begins with. You create a deployment as on the hosted service, with your client pointed at your own server, but that server accepts only user messages here.

**Resources.** What a deployment attaches for its runs. Memory stores are the only accepted kind, so repositories and uploaded files are out.

**Creating credential.** The credential used to create the deployment, which fixes what its runs can access. With a person's sign-in, runs act as that person and have the default access of the `user` role, even when that person is an administrator. With the server API key, runs have an administrator's access.

**Success.** The status a run earns the moment its session starts. A model call can fail afterward without changing it, so the session history is the place to confirm that the agent finished. For a deployment that has stopped starting sessions, list the runs that have errors, using the server API key.